**When a project session launches another session**

One session in a new-experience Claude project can start a further session for a user. Unless that further session is a thread on a user's machine, a Claude Enterprise reviewer won't find it by listing the project's remote sessions through the Claude Compliance API. Comparing against the project's chat total won't reveal it, because the total skips these sessions too. The two places with this exclusion are the `project_ids[]` filter and the `chats_count` field.